Delete project stops some scheduled tasks and can miss others. When a Claude Enterprise organization calls this Compliance API endpoint on a project in claude.ai's new projects experience, part of the project's scheduled tasks end, while the rest can keep running after the project is gone. A task that remains can be deleted in claude.ai by the user who owns it.